# Questions and Answers on Access to the S&P Global Plugin

**What is the S&P Global Plugin, and where is it published?**
It is a partner-built plugin at `plugins/partner-built/spglobal` in Anthropic's `anthropics/financial-services` GitHub repository. Its pre-built skills carry S&P Global's financial data and analytics into AI workflows, for financial professionals seeking AI-assisted research, analysis and document generation grounded in that data.

**Which subscription provides the data?**
The How to Use instructions in the plugin's README name two options, Capital IQ Pro or the S&P Global LLM-ready API. The same README lists the LLM-ready API subscription as a requirement under each individual skill.

**How does the LLM-ready API connect to Claude?**
It integrates with Claude or other applications via its MCP server, MCP being the open standard the skills are built on. The steps are published at docs.kensho.com/llmreadyapi/mcp/third-party/claude.

**Is the whole plugin needed to use one skill in Claude Desktop?**
No. A user opens Settings, navigates to Capabilities → Skills, clicks Add and uploads the skill file or files from the repository. One or several can be installed, and they are available immediately once uploaded.

**What about individual skills in Claude Code?**
The README directs users to the Claude Code documentation for those instructions.

**Can a firm on Microsoft Copilot use the skills?**
Yes. The README says to paste the skill content into a custom prompt or system instruction, depending on the Copilot configuration (M365 Copilot, Copilot Studio and so on). Where an enterprise deploys through Copilot Studio, it can upload knowledge sources directly.